**I'm new to leading a platform team and can't overhaul our whole development process at once. Will the AI-native SDLC course help me figure out where to begin?**

It will. Picking a starting point is one of the stated outcomes of "The AI-native SDLC playbook" on Claude Academy. The course divides the software development lifecycle (SDLC) into six stages, and you learn to identify what changes at each one between a traditional lifecycle and an AI-native one. The playbook is organized into plays, and the course teaches you to choose a first play from the playbook's dependency graph. Each play also names its own prerequisites under "Getting started", and several have none, which helps when you compare candidates.